Reading traffic logs from a service she just inherited, a maintenance developer named Aisha sees her application trading messages with a tool-providing program and wants to know which ones to learn first. The service uses the Model Context Protocol (MCP), so the two sides are an MCP client (inside her application's server) and an MCP server (the tool provider). Once connected, they exchange specific message types defined in the MCP specification. Two pairs are the main ones a developer works with. ListToolsRequest and ListToolsResult cover discovery: the client asks what tools exist and receives a list. CallToolRequest and CallToolResult cover execution: the client asks for a specific tool to be run with given arguments and receives the results. In each pair the client sends the request and the MCP server sends the result.